Prompts, resources and tools, the three building blocks of Model Context Protocol (MCP) servers, can combine in a single workflow. A prompt such as "Plan a vacation" guides the model through the task. Resources supply context, here calendar availability and travel history. Tools carry out the work: `searchFlights`, `searchHotels` and `bookVacation` on a Travel Server, `checkWeather` on a Weather Server, and `createCalendarEvent` and `sendEmail` on a Calendar/Email Server.